**Planning a repo layout: each new team gets a fresh Anthropic workspace plus a few Claude agents inside it. One Terraform configuration or several?**

Two. With the beta `anthropics/anthropic` provider, a single `terraform apply` can't create a workspace and also manage Managed Agents resources in it. The provider signs in before it plans, and the credential decides which workspace it acts in.

Have the first configuration create the `anthropic_workspace`. Put the agents and other Managed Agents resources in a second configuration, and run it with a credential for the new workspace.

Also set `workspace_id` in the second configuration's provider block. That makes the provider stop if the credential acts in any other workspace, instead of creating the team's agents in the wrong place.